**Q: Can I create my `McpServer` once at the top of the file and have the `serveStdio` factory return that same object? Building it repeatedly seems wasteful.**

Have the factory return a new `McpServer` on every call instead. The TypeScript Model Context Protocol SDK's `serveStdio` calls the factory whenever it needs an instance. One of those calls is for a `server/discover` probe, and that instance is discarded if the client falls back to the 2025-era `initialize` handshake. For that reason the construction belongs inside the factory, as in the MCP weather example server:

```typescript
function buildServer(): McpServer {
  const server = new McpServer({
    name: "weather",
    version: "1.0.0",
  });
  // register tools on server here
  return server;
}
```